**Q: I figured the conda mirror event in the Compliance API covers pip for Claude Science too, since it's all Python packages. Does it?**

No, the Python (pip) package index has its own update type: `claude_science_package_mirror_pip_index_changed`. You find it in the `updates` array of a `ClaudeOrganizationSettingsUpdated` activity, where it records a change to the organization's Claude Science package mirror setting for the pip index. Its `current_value` and `previous_value` are strings containing the HTTPS URL of the organization's pip index mirror, and null means that none is set.

```json
{
  "type": "claude_science_package_mirror_pip_index_changed",
  "previous_value": null,
  "current_value": "https://mirror.example.com/pypi/simple"
}
```

The conda channel mirror is tracked separately as `claude_science_package_mirror_conda_channel_changed`, so match on both types if you want to follow both mirrors.